A digital marketing agency creates Slack channels for new campaigns every week. After limiting Claude to an approved list, an operations developer starts designing a watcher: detect each new invitation of Claude, then call an API to switch Claude off in that channel.

The watcher isn't needed for those invitations. In Claude Tag, which runs Claude in Slack, a channel inherits settings from its workspace and the organization's Slack defaults. After an organization owner turns off the default **Enable Claude Tag in Slack** in claude.ai, a channel that Claude is invited to later inherits that default, and Claude stays off there.

This relies on the full lockdown, which includes clearing `enabled` on any workspace that stores `true`. To approve a campaign channel, set it up with `enabled` set to `true` through the Claude Tag API, a beta for Claude Enterprise organizations only.